# Walkthrough: from a pane to a prompt in a Claude Code mod

Suppose a mod (a Claude Code plugin extension using the `$` API) asks the user to pick a failing test and then passes the choice to Claude. Claude Code 2.1.333 (November 30, 2026) added each feature in this sequence.

First, the mod opens a pane with `$.ui.open` and the `wait` option. The call resolves when the pane closes, and it carries the `value` passed to `$.ui.close`, which here is the chosen test.

Next, the mod sends a prompt with `$.prompt.submit`. Claude may be in the middle of a turn, so the mod includes this option:

```js
wait: false
```

The prompt then enters the running turn at its next step instead of waiting for the turn to end. The release also added `consent` to the same call, together with `next.origin.isByPerson`: a prompt sent in answer to the user's press, typed command or answer counts as a turn the user started.

While work proceeds, the mod maintains one line on the notification bar. The `place`, `key` and `priority` options of `$.ui.toast` let it keep, replace and remove that line.

Finally, Claude calls a tool that the mod registered with `$.tool.register`. Registration accepts traits: read-only, concurrency-safe, destructive, runs code, a search hint, a when-to-use line and a display title. The mod's `tool.run` answer can use `content` to return text and image blocks, and `isEnd` to end the turn afterwards.